**Several keys, several signature lines: pairing them up**

With more than one key on hand, a verifier of the Compliance API's beta Access Transparency transparency log has to decide which key goes with which line of a checkpoint. It first passes over any signature line that carries a foreign origin. For the others, it decodes the base64 value and sets aside 4 leading bytes, leaving the signature proper. If those 4 bytes match no held key, the line is ignored. If they do match, the field they equal is that key's 8-hex-digit `key_hash`.